# Decision guide: which credential does the Claude Code GitHub Action need?

Unless told otherwise, the Claude Code GitHub Action (`anthropics/claude-code-action`) calls the Claude API directly, using your API key or OAuth token. The right input depends on where inference should run and how you want to authenticate.

| Your situation | What to set |
| - | - |
| You have a Claude API key | `anthropic_api_key` |
| You want to use a Claude subscription | `claude_code_oauth_token` |
| Inference should go through Amazon Bedrock | `use_bedrock: "true"` |
| Inference should go through Google Cloud's Agent Platform | `use_vertex: "true"` |
| Inference should go through Microsoft Foundry | `use_foundry: "true"` |
| Requests pass through an LLM gateway | The credential, in the step's `env` block |

**Staying on the Claude API.** Here `anthropic_api_key` is required, with two exceptions: workflows that use `claude_code_oauth_token` and workflows that use workload identity federation. To get the OAuth token for a subscription, run `claude setup-token`. Keep either credential in GitHub Secrets and never commit it to the repository.

**Using your own cloud account.** The three `use_` inputs route inference through your account with that provider. None of them needs `anthropic_api_key`. Bedrock, Agent Platform and Foundry all authenticate through OIDC identity federation in place of a Claude API key, which means the repository stores no static cloud credentials. Note the naming: the input for Google Cloud's Agent Platform is `use_vertex`.

**Going through a gateway.** This is the one row where the credential is not a `with:` key. It belongs in the `env` block of the action's step.